MultiVI can integrate datasets that have only one modality alongside full multiome data, according to the scvi-tools skill of Anthropic's bio-research plugin. One analysis might combine a full multiome dataset (RNA and ATAC), an RNA-only dataset and an ATAC-only dataset. Cells with both modalities are marked `'paired'`. ATAC data should be missing/NaN for RNA-only cells, and RNA data should be missing/NaN for ATAC-only cells. MultiVI handles this automatically during training.

```python
mdata.obs['modality'] = 'paired'  # For cells with both
```